Language names get logged in two places in the Zoom plugin's captions example for the Windows Meeting SDK, both through `std::wcout` and the `GetLanguageName()` method of `ILiveTranscriptionLanguage`. One is a change of the meeting's spoken language, handled by `onSpokenLanguageChanged`:

```cpp
if (spokenLanguage) {
    std::wcout << L"Spoken language changed to: "
               << spokenLanguage->GetLanguageName() << std::endl;
}
```

The other is a translation error, where both the spoken language and the target transcript language arrive as `ILiveTranscriptionLanguage*` pointers and are printed by `onLiveTranscriptionMsgError`.